A video agency on a Claude Team plan sees unused monthly API credits on its account and tells the developer of its subtitle editor to charge the editor's AI usage there. The developer is unsure whether that balance will cover it.

It won't. Charging a customer's Claude organization for Claude API requests is done with Linked billing, a beta feature of Claude Platform OAuth, and some promotional credits from Anthropic can't pay for those requests. The excluded credits include the monthly API credits that come with Claude Max, Ultra, and Team plans. Credits from Anthropic's partner, VC, and startup programs aren't eligible either.

What can pay is credit bought in the Claude Console for the agency's organization; an organization on invoiced billing is invoiced instead. If nothing on the agency's account can pay, the Claude API can refuse the request with a 402.